Job verification in canva-creator, a skill in Anthropic's small-business plugin, checks each Canva autofill candidate separately. A job counts as successful when this call returns `status == "success"` and `result.design.id` is present:

```
GET /autofills/{job_id}
```

Errors are handled per design. On `JOB_FAILED`, Claude is to read `job.error.message`, fix the field values or asset IDs, and retry once. On the first `RATE_LIMIT_EXCEEDED` of the session, it waits 60 seconds and retries that one candidate once, a rule meant to handle transient spikes.